`CMA_INFERENCE__ATTRIBUTION` (or `inference.attribution`) and `CMA_STORE__CREDENTIALS_ENCRYPTION_KEY` affect server startup in opposite ways after an upgrade of self-hosted Claude Managed Agents. The attribution setting stops the server by being present, so delete it if you come from 0.15.0 or earlier. The encryption key stops the server by being absent, so set it if you come from 0.14.0 or earlier. A deployment on 0.14.0 or earlier has to handle both.